An administrator investigating why a machine refused to start Claude Code, whether its policy helper is healthy, or which managed settings sources it runs on can find all three answers in a single OpenTelemetry event. The attributes to query are `error.type`, `managed_settings.helper.state`, `managed_settings.sources`, `managed_settings.source_behavior`, and `managed_settings.trigger`. The pair `managed_settings.settings` and `managed_settings.resolved_sha256` comes with `OTEL_LOG_MANAGED_SETTINGS=1`. The event's name is `managed_settings_resolved`.